AI Fluency for Scientists (beta) on Claude Academy explains that an AI such as Claude returns an answer based on statistical probabilities. Its example is this prompt, pasted into a new claude.ai chat:

```
Pick a random number between 1 and 10.
```

According to the course, the AI often picks 7. It learned from what people wrote, people have favorite numbers with 7 the most common, and the AI gives the most likely answer instead of a truly random one.